**Is grabbing the first content item safe?**

*I've been reading Claude's replies in Ruby by calling `.text` on the first element of `message.content`. A reviewer flagged it as fragile, and I don't see the issue.*

Your reviewer is right. In the Anthropic Ruby SDK, `message.content` is an array of polymorphic blocks, meaning its entries can be different classes: TextBlock, ThinkingBlock, ToolUseBlock and others. Calling `.text` on any entry that isn't a TextBlock raises NoMethodError, so your code breaks whenever the first entry is another kind.

Test each block's type before reading it:

```ruby
message.content.each do |block|
  puts block.text if block.type == :text
end
```

Write the comparison against `:text`, not `"text"`, because `.type` returns a Symbol.